**Does a helper remember its earlier findings?**

Yes, if it is a subagent. Picture a security agent in Claude Managed Agents (beta) that reported on a set of files. Later in the session, the agent that delegated the task sends it a question about one finding. The security agent still has all of its earlier turns to work from. The reason is that a subagent's session thread, its own event stream and conversation history, is persistent and remains available until you archive it.